Before an Ultra subscriber puts a task tracker or any other data-saving artifact on a Claude profile (in beta), the stored entries deserve a review, and so does each later addition. Signed-in Claude users can view whatever is currently stored, possibly including items that never appear on the page. Visitors who aren't signed in can't view it, and a person who copies the artifact gets an empty version without your entries. What signed-in visitors are seeing is the artifact's shared data in its current state.